The lab meeting is tomorrow morning, and Mei, a single-cell genomics researcher, has a fresh .h5ad file and no script for checking it. She needs to know whether the run looks healthy, drop the poor cells and bring the usual quality plots. Starting from an empty editor tonight is not appealing.

Claude's single-cell-rna-qc skill is built for this kind of need. It lets people working with single-cell RNA-seq data do three things without writing code from scratch: quickly assess data quality, identify and filter low-quality cells, and generate standard quality control (QC) visualizations. It applies scverse best practices and MAD-based filtering, and it accepts .h5ad and .h5 files.

Mei downloads the skill's ZIP file, opens skills in Claude.ai, selects Add, chooses the upload option and picks the zip. Claude then has the ability to run the QC on her data.